**Q: I've used the Claude Code Base Action for a while. Is there any Claude Code setting that it forces on its own, apart from what I put in `settings`?**

Yes. The Claude Code Base Action (`anthropics/claude-code-base-action@beta`) always sets `enableAllProjectMcpServers` to `true`. Its README gives the reason as ensuring that MCP servers work correctly. You do not need to add the setting to your inline JSON or your settings file. Note the action's trust model as well: Claude reads project-level configuration such as `.mcp.json` from the working directory, and the action enforces no trust boundaries on its own. The caller is responsible for ensuring that the working directory and prompt are trusted.